**The `container` field on a `pause_turn` response**

A Claude Messages API response with `stop_reason: "pause_turn"`, returned when the server-tool loop hits its iteration limit, can include a `container`. Containers are associated with the code execution tool, which supports container reuse. When the field is present, send the container's ID back in the continuation request so that the turn keeps its files. The ID goes alongside the usual parts of a continuation: the unchanged assistant content and the same `tools`.